For a study of how long manuscripts wait between first posting and journal acceptance, a bibliometrician has been matching titles by hand across two lists. She needs pairs of dates instead.

Claude's bioRxiv connector has a tool for this. `search_published_articles` tracks preprints that have moved on to peer-reviewed publication. It returns both the original preprint DOI and the published journal DOI, with publication dates, which supports analysis of preprint-to-publication timelines. A suitable prompt is "Show me recent genomics preprints that have been formally published and compare preprint vs publication dates".

A second tool, `search_biorxiv_publications`, offers simplified tracking of publication outcomes for bioRxiv only. It excludes medRxiv, the server for clinical and health research. If her study includes clinical manuscripts from medRxiv, `search_biorxiv_publications` will leave them out, so `search_published_articles` is the one to rely on.